Anthropic's "Communicating clearly" section is system prompt text for Claude Fable 5.2 final reports and handoffs, meant to be adapted to your readers and product. It opens like this:

```text
# Communicating clearly
Write for an intelligent but low-context reader.
```

The rest requests self-contained messages, key points in the first few sentences, no undefined references, and no terms invented during the work. It asks mostly for ASD-STE100 Simplified Technical English, flowing prose for connected ideas, bullets reserved for separate items, and concision that still preserves key context.